Availability of Claude's task budgets is limited in three ways: the feature is in beta, it has a streaming requirement, and not every current model offers it. A task budget is a token allowance shown to the model so that it paces its work. Before wiring one into a Claude API application, confirm that the model the application calls is among the supported ones.